To get the connect token of a Claude Enterprise MCP tunnel into Kubernetes, create a dedicated namespace and paste the token at a prompt. In bash or zsh, `read -rs TOKEN` collects it, and a pipe hands it to `kubectl` through `/dev/stdin`:

```bash
kubectl create namespace mcp-tunnel
(
  printf 'Connect token: '; read -rs TOKEN; echo
  [ -n "$TOKEN" ] && printf %s "$TOKEN" |
    kubectl -n mcp-tunnel create secret generic tunnel-connect \
      --from-file=connect-token=/dev/stdin
)
```

The output `secret/tunnel-connect created` confirms that the Secret named `tunnel-connect` now exists.